The one-line installer and interactive `claude auth login` are two host-side flows in a Claude Code self-hosted deployment that reach `claude.ai`. The installer fetches `install.sh` from `claude.ai` at install time. The interactive login is used by the guided setup, by `doctor`'s signed-in mode and by CI dispatch. Run both flows from a host whose egress allows `claude.ai` rather than widening the egress of session containers. Self-hosted environments are a public beta on Team and Enterprise plans.